`:<chart-version>` is the version part of the Helm chart address used to deploy a Claude Enterprise MCP tunnel. When Helm stops with `chart reference digest mismatch`, and the version and digest in your command both prove correct, you contact your Anthropic account team. If a change is urgent in the meantime, delete `:<chart-version>` from the chart address and leave in place the digest that you verified. Don't swap in the registry's digest from the error text. On a research preview tunnel, these steps hold only from release 3.0.0.